**Worked Example: From a First Request to a Favorite Teacher with Insight Timer in Claude**

This illustration uses only the abilities described on the Claude marketplace listing for Insight Timer, a library of meditation, sleep tracks, breathwork, music, and spiritual talks. The user and her choices are imagined.

A user who has added Insight Timer to Claude begins by asking for a guided meditation. That is one of four content types the listing says can be requested. She could equally have asked for breathwork, an ambient soundscape, or a dharma talk.

Suppose the first suggestions run longer than she wants. She asks for something shorter, which is a refinement by duration. Language and voice are the other two refinements that the listing names, so she could also ask for a session in another language or with a different voice.

She picks a meditation and plays it. Playback takes place in Insight Timer.

Afterward she has two ways to continue. If the session as a whole suited her, she can tell Claude "more like this." If it was the teacher she loved, she can ask to hear more from that teacher.

The marketplace page also lists the tools that come with Insight Timer in Claude. There are two, `search_content` and `send_event`. The page gives their names without explaining them, so this example does not assign either tool to a particular step.